**Live artifacts in Claude Cowork: what they are**

The term *live artifact* refers to an artifact that was made in Claude Cowork before August 19, 2026. Anything made in Cowork on or after August 19, 2026 behaves like any other Claude artifact.

A live artifact has not been retired. It remains in the Artifacts view, it continues to work, and it can still be opened and shared. What it lacks is in-place editing: its contents can't be changed where it sits.

One group of organizations is an exception. An organization that uses customer-managed encryption keys (CMEK), zero data retention (ZDR), or a HIPAA-ready configuration keeps using live artifacts in Cowork.

Sharing for live artifacts works as it always has, and it is bounded by the organization. A live artifact has no external link and no public link, so it can't be sent to someone outside the organization that way. It also offers no way to select individual recipients. Access follows the link: any member of the organization who holds it can open the artifact.

The people who receive such links should be careful about what they open. A shared live artifact should be opened only when it comes from a trusted person, and an artifact made by someone else deserves the same caution as a file from an unknown sender.